A manual control in claude.ai Security posture is a recommended setting or practice whose result is decided by a person. The reason is that Anthropic cannot read the setting involved. That happens, for example, when the setting lives in another vendor's console. `oauth_conditional_access` is a manual control. This kind is one of three in Security posture, next to automatic controls and information-only controls.